# Decision guide: getting a first Claude Tag API call to work

A first call to the Claude Tag API can fail on access or setup. Work through these questions in order.

**Is your organization on Claude Enterprise?** The API is a beta that is available to no other organizations. If it isn't enabled for yours, every endpoint answers `404`.

**Are you using an SDK or the `ant` CLI?** Install the latest version before you call the API.

**Do both headers go out with the request?**

```text
x-api-key: <your Enterprise Admin API key>
anthropic-beta: experimental-claude-tag-2026-10-21
```

Each omission has its own symptom. Leaving out the beta produces `404` on every endpoint, the same result as a disabled API. Leaving out `x-api-key`, or sending a key that the API doesn't recognize, produces `401`.

**Did you get `403`?** Look in the response, which follows the standard Claude API error shape, for `error.details.error_code`.

- `organization_level_scoped_api_key_required`: what you sent isn't an Enterprise Admin API key that belongs to the organization as a whole. Ask your primary owner for one.
- `api_key_scope_missing`: the key lacks the scope that the request needs, which is `read:claude_tag` for a read and `write:claude_tag` for a change.
- Another code: `403` codes concern the kind of key, its scopes, or a change that your organization can't make.
- No code: consider where the request originated. If it came from a Claude sandbox with restricted network access, send it from outside the sandbox.

**Did you get some other status?** Use the error code when the response includes one, since it separates the causes that share a status. With no code, handle the failure by its HTTP status.